The lead on a school-bus tracking service wants a list of the GitHub projects an agent will work on, and she has started writing her own wrapper class for the entries. The Java SDK for Claude Managed Agents already has the type: `SessionCreateParams.Resource` represents something mounted on a session. Its factory method `ofGitHubRepository(...)` takes a built `BetaManagedAgentsGitHubRepositoryResourceParams` and turns it into such a resource, which suits collecting several repositories with `List.of(...)`:

```java
import java.util.List;

var resources = List.of(
    SessionCreateParams.Resource.ofGitHubRepository(BetaManagedAgentsGitHubRepositoryResourceParams.builder()
        .url("https://github.com/org/frontend")
        .mountPath("/workspace/frontend")
        .authorizationToken("ghp_your_github_token")
        .build()),
    SessionCreateParams.Resource.ofGitHubRepository(BetaManagedAgentsGitHubRepositoryResourceParams.builder()
        .url("https://github.com/org/backend")
        .mountPath("/workspace/backend")
        .authorizationToken("ghp_your_github_token")
        .build()));
```

For a single repository, the params object can go straight to `.addResource(...)` on `SessionCreateParams.builder()` without this wrapper. The repository params class is in the beta package `com.anthropic.models.beta.sessions`.